The Hardware Buddy BLE Protocol defines two one-shot messages that the Claude desktop app sends when a device connects. The first is a time sync, an array holding epoch seconds followed by the timezone offset in seconds:

```json
{ "time": [1775731234, -25200] }
```

The second is the owner message, which carries the user's first name as taken from their account:

```json
{ "cmd": "owner", "name": "Felix" }
```